For comparing spreadsheets, images or text, or for producing a redline (a marked-up view of changes) of a PDF or Word document, the Claude plugin marketplace lists a plugin that does these jobs on the user's own computer. The comparisons and redlines are carried out with Diffchecker Desktop. The plugin is named Diffchecker, its maker goes by the same name, and the marketplace shows it as Anthropic verified.